Two companies share code for a freight-quote chatbot. The snippet works for the contractor who wrote it, yet under Noah Bergström's organization the same call to the Claude API comes back with status `400` and a complaint about an unexpected value. He has compared the experimental feature's name character by character and found no typo.

The name can be right and the request can still fail. The Claude API returns a `400` error when the `anthropic-beta` header, which names the beta features to enable, asks for a beta the organization doesn't have access to. That response is the same one an invalid beta name gets, with error type `invalid_request_error`, so it can mean either a wrong name or missing access. Noah confirms the name against the feature's documentation; if it matches exactly, missing access for his organization is the other cause of this error.